The `media_params.audio` object describes the audio format that a Zoom RTMS client requests in its media handshake. In the example from the partner-built Zoom plugin's RTMS lifecycle guide (anthropics/knowledge-work-plugins), the handshake uses `media_type: 9` for audio plus transcript, and the audio settings ask for raw audio at 16kHz, in mono, encoded as L16 PCM, as a mixed stream delivered in 20ms chunks.

```javascript
audio: {
  content_type: 2,          // RAW_AUDIO
  sample_rate: 1,           // 16kHz
  channel: 1,               // Mono
  codec: 1,                 // L16 (PCM)
  data_opt: 1,              // Mixed stream
  send_rate: 20             // 20ms chunks
},
```